# How to turn on Claude Approvals in observe mode

Claude Approvals, the GitHub pull request check that lists outstanding approvers, takes two pull requests to try out: one adds the policy file, and the other shows the check. These steps use the starter policy "Keep two people on each change", which asks for two people on every change and limits Claude to comments.

**1. Add the file.** From a branch in the repository, open a pull request that contains only the policy, saved as `.claude/approvals.yml` in the repository's root:

```yaml
# .claude/approvals.yml
version: 1
mode: observe
rules:
  - purpose: "A change takes two people."
    paths: ["**"]
    verdict: { claude: comments, seats: 2 }
    advisory: [claude/code_review]
  - purpose: "A change in a .claude folder takes two people."
    paths: ["**/.claude/**"]
    nested: inherit
    verdict: { claude: comments, seats: 2 }
```

The first rule names `claude/code_review` under `advisory`, so pull requests can receive a Code Review that is billed.

**2. Wait for Claude's comment, then merge.** Merge after Claude comments that it "found the policy file in this change valid". An invalid file produces a failed check titled **This change breaks a policy file**. Correct the file in the same pull request.

Merging puts the file on the default branch, which turns Approvals on for the repository. Billing can start from that moment.

**3. Open a second pull request.** Target the default branch, and do not mark the pull request as a draft. A **Claude Approvals** check appears, and its title begins with **(observe mode)**. That prefix reflects the `mode: observe` line: the check shows what the policy would decide and normally counts as passing.